**Auditing the Claude Desktop deployment configuration**

Members' Claude Desktop apps learn their inference provider and desktop policies from the organization's deployment configuration. An administrator creating or replacing it produces a record in the Compliance API's activity feed that omits the configuration content and describes the change instead. It names the provider, status and version that resulted. It identifies changed endpoint settings along with their old and new host names, changed settings that run or read something on members' machines, and changed non-URL provider, project, account or client settings. To find it, filter `GET /v1/compliance/activities` by `claude_desktop_deployment_configuration_updated`.